**Q: How do I get an MCP-app widget to pick up the host's light or dark theme at startup and keep tracking it?**

Use one handler for both cases, as the `build-mcp-app` skill in Anthropic's `mcp-server-dev` plugin does. Its `applyHostContext(ctx)` function toggles a `dark` class on the root element when the theme is `"dark"` and, when style variables are present, passes them to `applyHostStyleVariables`, which writes the host's CSS tokens onto `:root`. With `app` as the widget's `App` instance, the handler is assigned to `app.onhostcontextchanged` before `await app.connect()`, then called once with `app.getHostContext()`:

```js
const { App, applyHostStyleVariables } = globalThis.ExtApps;

function applyHostContext(ctx) {
  document.documentElement.classList.toggle("dark", ctx?.theme === "dark");
  if (ctx?.styles?.variables) applyHostStyleVariables(ctx.styles.variables);
}
app.onhostcontextchanged = applyHostContext;
await app.connect();
applyHostContext(app.getHostContext());
```